**Which workspace do customer-token requests land in?**

*We have several workspaces in our Claude organization, and I never chose one when calling with a Linked billing customer's token.*

The choice was made on the app. Requests that carry a customer's OAuth access token run in whichever workspace you set as your OAuth app's default.

That gives the workspace more weight than it may appear to have: archiving it revokes every token in it. Before you archive any workspace, check whether it is the default for your Linked billing app. Linked billing is part of Claude Platform OAuth, a Beta Service, so this behavior can change during the beta, and the service might not be suitable for production use.